Custom tools in Claude Managed Agents (beta) are run by your client code, so a loop following dynamic workflow runs must pick which calls to execute on arrival. It picks those already permitted, feeds the tool's name and input to your function, and sends back the text that results. The check is `event.evaluated_permission` being `"allow"` on an `agent.custom_tool_use` event. TypeScript, with `callTool()` written by you:

```typescript
case "agent.custom_tool_use": {
  if (event.evaluated_permission !== "allow") break;
  const result = await callTool(event.name, event.input);
  // send result as the answer to this call
  break;
}
```